**Worked Example: Two Requests to Zoom's Token Endpoint**

Consider two apps that both need a Zoom access token. One is a backend script for its owner's account; the other is a SaaS product added by other Zoom users. Both POST to `https://zoom.us/oauth/token`, but the Zoom plugin's OAuth guide (from the partner-built Claude plugin in anthropics/knowledge-work-plugins) shows different bodies and responses.

**The backend script uses Server-to-Server (S2S) OAuth.** It sends its request directly:

```
POST /oauth/token
grant_type=account_credentials
account_id={ACCOUNT_ID}
Authorization: Basic {CLIENT_ID:CLIENT_SECRET}
```

The body is sent with `Content-Type: application/x-www-form-urlencoded`, and the Basic value is the base64 encoding of `CLIENT_ID:CLIENT_SECRET`. Zoom answers with `access_token`, `expires_in`, `scope` and `token_type`, and the script attaches the token to API requests as a Bearer token.

**The SaaS product uses User Authorization OAuth.** It must first obtain a code. When a user clicks "Add App", the product redirects the browser to `https://zoom.us/oauth/authorize`, passing `client_id`, `redirect_uri`, `response_type=code` and a random `state`. Once the user clicks "Allow", Zoom redirects to `{REDIRECT_URI}?code={CODE}&state={STATE}`. The app server then exchanges that code:

```
POST /oauth/token
grant_type=authorization_code
code={CODE}
redirect_uri={URI}
Authorization: Basic {CLIENT_ID:CLIENT_SECRET}
```

This response holds `access_token`, `refresh_token` and `expires_in`. The product stores the tokens encrypted for each user and calls the Zoom API with `Authorization: Bearer {ACCESS_TOKEN}`.

Both requests carry the same Basic header shape. The S2S body names an account, while the user-flow body names a code and a redirect URI.